**Q: Got `'claude-opus-5-5' does not support tool types: computer_20251124.` Do I just swap the type string and keep my other fields?**

Swap the type and strip the rest. On the Claude API, Claude Opus 5.5 returns that 400 for a `tools` entry of type `computer_20251124`, and the message continues with `Did you mean one of` and the types that the model accepts. The computer-use entry you want is this:

```json
{
  "model": "claude-opus-5-5",
  "tools": [{"type": "computer_toolset_20260801"}]
}
```

The entry has no `name` and no display size, so remove those fields if your old definition had them. It also needs no beta header.